`anthropic.CacheControlEphemeralParam` is the struct behind a prompt caching marker in the Claude Go SDK, and its `TTL` field sets the cache's time to live. Writing the struct as a literal with `TTL: anthropic.CacheControlEphemeralTTLTTL1h` gives a 1-hour cache on the Claude API in place of the 5-minute default. The constant's name contains `TTL` twice in a row.

```go
System: []anthropic.TextBlockParam{{
    Text: longSystemPrompt,
    CacheControl: anthropic.CacheControlEphemeralParam{
        TTL: anthropic.CacheControlEphemeralTTLTTL1h,
    },
}},
```